**Unpacking Claude's JSON into a tuple: safe?**

*In Python I do `title, author, year = result.values()` on structured outputs from `claude-opus-5-6`. It seems fine so far. Any reason not to?*

Switch to key lookups. Structured outputs, the Claude API feature that makes a response follow your JSON Schema, preserve order in one case only: required properties in a JSON output follow the order of the schema's `properties`. Optional properties can land anywhere with most schemas, and strict tool inputs can arrive in any order. Your unpacking works while all three fields are required, but making `year` optional later could put values in the wrong variables.

```python
title = result["title"]
author = result["author"]
year = result.get("year")
```

Reading by name gives the same result wherever each property appears.